The webinar "Scaling AI Agent Development at Netflix: Production Insights with Claude Sonnet 4.5", hosted on demand on claude.com, covers Netflix's internal AI infrastructure strategy. According to the webinar's description, that strategy delivers quality context by three means: centralized infrastructure, configuration management and rigorous evaluation frameworks. Netflix engineering leaders and Anthropic's Applied AI team present this material as part of a wider look at AI-powered productivity across Netflix's 3,000+ developers.